**Steps for reconstructing an edit to a Claude Tag domain entry**

*Recipe please: update event in hand, need the delta.*

1. Take the `rule_id` from the `ccr_agent_proxy_rule_updated` event.
2. Find the previous Activity Feed rule event with that same `rule_id`. It may be the `ccr_agent_proxy_rule_created` event or an earlier update.
3. Compare fields such as `hosts`, `ports`, `methods`, `path_pattern_count` and `action` between the two.

This works because each event describes the domain entry after its change. It misses edits to the text of a path pattern or path prefix, so read the entry for the current text. Changes made while the Compliance API was off were never recorded, which can leave holes in the history. The Claude Tag API is in beta, for Claude Enterprise organizations only.